**Four credential getters that stop returning `null` in Java**

Code that inspects a backend's credentials needs new variable types after moving from v2 to v3 of the Anthropic Java SDK, the first version on Claude API version `2026-10-21`. Where `null` once meant "no credential of this kind", an `Optional` now carries the answer, as it previously did only for `apiKey()` on `BedrockMantleBackend` and `AwsBackend` among these backends' key getters.

```java
Optional<String> apiKey = backend.apiKey();
if (apiKey.isPresent()) {}
```

The four getters to update are `AnthropicBackend.apiKey()` and `AnthropicBackend.authToken()`, both `Optional<String>`, plus `BedrockBackend.apiKey()` and `BedrockBackend.awsCredentialsProvider()`.